The address a gateway sees for itself can differ from the address an agent actually called, and a redirect would name the gateway's version. For that reason the Claude Tag Custom Gateway sample issues no redirect over a trailing slash. A call to either of two routes gets a direct answer with the slash or without it: `/list-services`, which tells the agent what services it may use, and `/services/{name}`, which proxies to a downstream service.